**Q: We want emails that fit where a customer is in their relationship with us, like an abandoned cart reminder or a note to win back someone who left. Which part of Email Design & Copy - Automations.app covers that?**

Use `design-lifecycle-email`. This skill in the Email Design & Copy - Automations.app plugin, listed in the Claude marketplace, is meant for messages that depend on a lifecycle stage or a customer event. It both designs and writes the email, and it delivers finished responsive HTML. Six email types are named for it: welcome, onboarding, trial activation, abandoned cart, post-purchase and win-back. Your two examples, the cart reminder and the win-back note, are both on that list.